Claude's Active sessions list, found under Settings > Account, shows four pieces of information for each login:

- Device and browser: the browser and operating system
- Location: an approximate place based on IP address
- Updated (Last active in the updated Settings layout): when the session was last used or modified by a policy change
- Current session: a badge that marks the session in use right now